Polygraphs, profiling, deepfake detection, risk assessment and evidence reliability are the law enforcement uses named in a summary of Annex III, the EU AI Act's list of high-risk areas. For migration, asylum and border control it names travel document verification, examination of applications and risk assessment, and for justice and democratic processes it names influencing elections along with research and interpretation. Claude works from this summary when running `/ai-inventory` in the ai-governance-legal plugin, where it is flagged for verification against the current text.